Does any certificate option for a Claude Enterprise MCP tunnel free you from watching an expiry deadline? None does. A setup token or "your own CA" leaves renewal of the server certificate to the tunnel stack's setup component, and "your own server certificate" leaves it to you. The certificate authority (CA) is another matter, because it expires whichever option is in use. The task left to you in every case is timely CA replacement.